# Reference Card: Request Features That Changed at Claude 4.6 and Claude 4.7

Developers using the Claude API meet two version boundaries when they upgrade request code from earlier Claude generations.

| Feature | Boundary | Status | What to do |
| --- | --- | --- | --- |
| Extended thinking | Claude 4.6 and later | Should be replaced | Move to adaptive thinking and control depth with effort |
| `budget_tokens` | Claude 4.7 and later | Returns a 400 error | Remove it and use adaptive thinking |
| Prefilled response on the last assistant turn | Claude 4.6 models onward, and Claude Mythos Preview | Not supported | Move to an alternative |

**Adaptive thinking and effort.** Adaptive thinking is the thinking configuration to use from Claude 4.6 onward. Effort is the control that decides how deeply the model thinks.

**`budget_tokens`.** This thinking parameter belongs to the older configuration. The advice to leave extended thinking begins at Claude 4.6, and the 400 error for this parameter begins at Claude 4.7. Its name depends on the SDK language, which matters when searching a codebase:

| SDK language | Spelling |
| --- | --- |
| Java | `budgetTokens` |
| PHP | `budgetTokens` |
| C# | `BudgetTokens` |
| Go | `BudgetTokens` |

Whichever spelling the code uses, Claude 4.7 and later models answer with a 400 error.

**Prefill.** In a prefilled request, the application writes the start of Claude's reply into the final assistant turn. This boundary comes one version earlier than the `budget_tokens` error, so an application that targets a Claude 4.6 model already has to drop prefill.